Runtime choice and node placement might look like separate settings, but self-hosted Claude Managed Agents on Kubernetes gets both from a single object. Consider an operator whose nodes can run neither gVisor nor Kata and who wants sandbox pods on `runc`, the standard container runtime, on reserved nodes. The operator defines one such object for `runc` and then writes its name into the sandbox values file, `cma-values.yaml`. The object is a RuntimeClass.